# How to Install the Product Management Plugin and Write a First PRD

Anthropic publishes the Product Management plugin in its `anthropics/knowledge-work-plugins` GitHub repository. The plugin was designed primarily for Cowork, Anthropic's agentic desktop application, and it works in Claude Code as well. Its scope is the full product management workflow: feature specs, roadmaps, stakeholder communication, user research synthesis, competitor analysis, and product metrics.

## Step 1: Add the marketplace and install

Two commands are needed, in this order. The first adds the repository as a plugin marketplace, and the second installs the plugin from it.

```
claude plugin marketplace add anthropics/knowledge-work-plugins
claude plugin install product-management@knowledge-work-plugins
```

## Step 2: Learn the slash commands

Installation provides seven slash commands: `/write-spec`, `/roadmap-update`, `/stakeholder-update`, `/synthesize-research`, `/competitive-brief`, `/metrics-review`, and `/brainstorm`.

## Step 3: Run `/write-spec`

The `/write-spec` command takes a problem statement or feature idea and produces a feature spec or a structured product requirements document (PRD). The document includes user stories, requirements prioritization, success metrics, and scope management. The plugin's README illustrates the exchange this way:

```
You: /write-spec
Claude: What feature or problem are you speccing out?
You: We need to add SSO support for enterprise customers
Claude: [Asks about target users, constraints, success metrics]
Claude: [Generates full PRD with problem statement, user stories, requirements, success metrics, open questions]
```

The plugin's skill on the same subject is `feature-spec`, which covers PRD structure, user stories, requirements categorization, and acceptance criteria.